When a Compliance API call for Security posture results on Claude Platform comes back with status 400, two causes are worth checking. The first is a query string: the endpoint accepts no query parameters and rejects a request carrying even one. The second is a missing version header. The URL should therefore end at `/security_posture`, and the request should include `anthropic-version`, for example with the value `2026-10-21`.